# Code review: a telemetry configuration for Claude Desktop on 3P

A colleague proposed these managed-configuration values for Claude Desktop on 3P (a third-party deployment). The OpenTelemetry collector is hosted by an outside vendor.

```json
{
  "otlpHeaders": { "X-Tenant": "ops", "Authorization": "Bearer …" },
  "otlpAuthMode": "inference-credential",
  "otlpResourceAttributes": { "team": "ops" },
  "usageTags": [
    { "name": "client", "header": "X-Client" }
  ]
}
```

**`otlpHeaders`: remove `Authorization`.** These static headers (since 1.2581.0) are meant for routing and tenants, so `X-Tenant` can stay. Credentials go through `otlpAuthMode` or `otlpHeadersHelper`.

**`otlpAuthMode`: change to `none`.** The key (since 1.30096.1) with `inference-credential` hands the user's bearer-token inference credential to the collector, and that credential can make model requests as the user. It suits only a collector we operate. For this vendor, point `otlpHeadersHelper` at a script that supplies a credential limited to sending telemetry.

**`otlpResourceAttributes`: a note.** The collector will also get `process.owner`, the OS login name, because the app always sends it. If we want another value there, we add `process.owner` to this object.

**`usageTags` (beta, since 18.57950.0): check the omitted attributes.** With no `values` list, users type free text for the client. Without `required`, nothing obliges them to fill in the tag when creating a project. `chatsAndSessions` falls back to `off`, so chats and sessions outside a project cannot be tagged; use `optional` or `required` if we want that.

**`header`: expect gaps.** Only model requests that have the tag put its value in `X-Client`. Untagged requests retain the value from `inferenceCustomHeaders`, and Code sessions that a launcher starts never send the tag in this header.